The person who adds an AWS KMS key in Claude for customer-managed encryption keys (CMEK) needs the key's ARN. Console users get it from the key's page in **Customer managed keys**. AWS CLI users get it when they create the key, using a key policy stored in `key-policy.json` and the key's region in place of `<REGION>`:

```bash
aws kms create-key --region <REGION> --description "Anthropic CMEK" --key-usage ENCRYPT_DECRYPT --policy file://key-policy.json
```

The field in this command's output that holds the ARN is `KeyMetadata.Arn`.